A DevOps engineer, Henrik, is wiring the Claude Agent SDK into his pipeline so that Claude fixes lint errors on each branch and comments on diffs. No one watches the run in a terminal, and he assumes that means writing a system prompt from nothing.

He doesn't need to. Output that the triggering person never reads in a terminal usually points toward a custom prompt, but unattended coding automation is the exception. A CI job that fixes lint errors or reviews diffs still fits the `claude_code` preset, the system prompt the Claude Code CLI uses, because coding work of that kind is what the preset is written for. In Python:

```python
options=ClaudeAgentOptions(
    system_prompt={"type": "preset", "preset": "claude_code"},
)
```

Henrik has to set it explicitly. Without it, the SDK uses a minimal prompt lacking the preset's security and safety instructions.